Developers who want feedback on something they built with Claude, or who want to meet other developers, are pointed to r/ClaudeAI on Reddit and to the #share-your-project channel on Anthropic's Discord. Both are named as the best venues for showcasing a project in the Community Projects & Resources part of the Claude Cookbooks Issue & Contribution Guidelines, in the anthropics/claude-cookbooks repository.